A subtitle syncing tool lets Claude launch helper scripts through a shell. One verbose script prints all its environment variables at startup, and the developer spots her own API key in the text going back into the conversation.

The `run_bash` function in Anthropic's orchestration mode example for the Claude API (Python SDK) removes the credentials before running any model-requested command:

```python
without_keys = ["env", "-u", "ANTHROPIC_API_KEY", "-u", "ANTHROPIC_AUTH_TOKEN"]
proc = subprocess.run(
    [*without_keys, "bash", "--norc", "-c", command],
    cwd=WORK_DIR,
    capture_output=True,
    text=True,
    errors="replace",
    timeout=BASH_TIMEOUT_SECONDS,
)
```

`env -u` unsets both variables for the child process. The `--norc` flag skips `~/.bashrc`, which could export them again. `WORK_DIR` is the launch directory, and `BASH_TIMEOUT_SECONDS` is 60.

Neither step is a sandbox. The command still runs with the permissions of the launching process, and the function's docstring reads "No sandbox: example code only."